**Does the server encrypt or back up file contents?**

A self-hosted Claude Managed Agents server applies no encryption to the contents of files, and a backup of its database won't contain them. Operators who turn on the preview Files API have to arrange both protections themselves. The thing to encrypt and back up is the bucket or directory where the contents actually live, known as the file store.